**Session transcripts in a database: one entry per row**

With a relational database or a document store as the backend for Claude Agent SDK sessions, each transcript entry can become its own row or document holding JSON. A key assigned at insert time determines the order, and order matters because a `SessionStore` must return entries from `load` in the sequence they were appended. The SDK's reference adapter for this storage type uses Postgres as the example. Copy it from `postgres_session_store.py` for Python or from `examples/session-stores/postgres` for TypeScript; it is not available as a package.